**Questions and answers: ways to customize Claude Code, 2.0.12 to 2.0.32**

*What can a Claude Code plugin add?*
Custom commands, agents, hooks and MCP servers, obtained from marketplaces. Anthropic released the Plugin System in version 2.0.12, with `/plugin install`, `/plugin enable/disable` and `/plugin marketplace` for management.

*How does an author check a plugin?*
The `/plugin validate` command, also from 2.0.12, validates a plugin's structure and configuration.

*Which version first supported Claude Skills?*
Version 2.0.20.

*Were output styles discontinued?*
No. They were deprecated in 2.0.30, which directed users to plugins, CLAUDE.md, `--system-prompt`, `--system-prompt-file` or `--append-system-prompt` instead. Community feedback led to their un-deprecation in 2.0.32.

*Can a custom agent be kept from using a tool?*
Yes, since 2.0.30. That release added `disallowedTools`, a field in custom agent definitions for explicit tool blocking.

*What changed for hooks in this period?*
Prompt-based stop hooks were added in 2.0.30.

*Can an enterprise govern MCP servers?*
An enterprise managed allowlist and denylist for MCP has been supported since 2.0.22.

*When did SSE MCP servers become usable on the native build?*
They were enabled there in 2.0.30.

*Which release in this range changed customization in the most ways?*
Among the items above, 2.0.30 accounts for four: the output styles deprecation, `disallowedTools`, prompt-based stop hooks and SSE MCP servers on the native build.